**Q: My understanding is that the token usage object for a Managed Agents session thread in the Claude API is a total for the whole thread, not just the latest turn. Have I got that right?**

You have. The beta object is named `BetaManagedAgentsSessionThreadUsage`, and it is described as "Cumulative token usage for a session thread across all turns." Its figures add up the tokens from every turn of the session thread rather than reporting one turn in isolation.

Keep the scope in mind too: the object describes one session thread. Timing is handled by a different object, `BetaManagedAgentsSessionThreadStats`, which holds timing statistics for a session thread. Both objects are part of the threads portion of the Claude API's beta sessions API.